**Q: I assumed search-strategy in Anthropic's enterprise-search plugin was something I invoke myself when I want a smarter search. Is that right?**

No. The skill's frontmatter, the metadata block at the top of its `SKILL.md` in anthropics/knowledge-work-plugins, marks it as not user-invocable:

```
name: search-strategy
user-invocable: false
```

The skill describes itself as "The core intelligence behind enterprise search." It takes a single natural language question, such as "What did we decide about the API migration timeline?", and turns it into parallel searches tailored to each connected source. From those searches it produces ranked, deduplicated results, which are then synthesized into one coherent answer.